**Q: I'm new to StoreConnect themes. What in the StoreConnect Agent Skills plugin deals with writing template logic and getting record data onto a page?**

That is the job of the `storeconnect-liquid` skill. Within the StoreConnect Agent Skills plugin for Claude, it covers writing StoreConnect Liquid template logic and reading record data. Its topics include Drops and their exact attributes, search pages, and these five tags:

```liquid
{% query %}
{% cache %}
{% component %}
{% paginate %}
{% update %}
```

Some neighboring subjects have their own skills in the plugin. Reload events for `{% component %}` appear under `storeconnect-components`, while cache key design and pagination cost appear under `storeconnect-debug-performance`.